**Bash tool and text editor tool: how they are declared**

The bash tool and the text editor tool are examples of Anthropic-schema client tools in the Claude API. Like other client tools, they go in the top-level `tools` parameter of the request. What identifies each one is a `type` value that is versioned by date. The fields that an entry accepts are particular to that tool, so what is valid for bash should be checked separately from what is valid for the text editor.